The Claap plugin for Claude works with the Claap workspace a user already has. Each call is scoped to a single workspace and to that user's own permissions, which means Claude sees exactly what the user sees in Claap. The plugin's Claude marketplace listing adds that private spaces stay private.